`$.tool.check` is what Claude Code's sec-default mod uses when an effect of a person's mod matches a model call it remembers. The check runs past the user tier (where a person's installed plugins sit) and on the rules alone, as Bash where an `mcp__` tool's text goes to a shell. An allow passes. Any other result is refused in one line that names `tool.run`, the event where a mod serves a call that was allowed. A repeated `$.agent.call` is not refused; it is checked as the model's call is.